# Worked example: reading one compliance review case

A request to the Claude API's beta List Review Cases endpoint sets no `status` parameter, so `GET /v1/compliance/review/cases` returns open and closed cases alike. `status=open` would keep only those awaiting a response, and `status=closed` only those Anthropic has stopped waiting on. One element of `data`, with placeholder values and some fields omitted, looks like this:

```json
{
  "type": "compliance_review_case",
  "id": "rvc_...",
  "organization_id": "organization_id",
  "workspace_id": null,
  "status": { "type": "open" },
  "enforcement_action": { "type": "refusal" },
  "enforcement_actions": [
    { "type": "refusal" },
    { "type": "warning_letter" }
  ],
  "transcripts": [
    { "item_id": "item_id", "user_profile_id": null }
  ]
}
```

**Whose case is it?** In a real response, `organization_id` is the UUID of the organization that sent the flagged messages. The null `workspace_id` is ambiguous: the messages may have no workspace, or they may come from the default workspace. A populated value has the form `wrkspc_...`.

**What did Anthropic record?** The array runs oldest first, so the refusal of at least one listed message came before the warning that Anthropic emailed to the organization. A third type, `organization_banned`, would mean a suspension of the whole organization. More entries can arrive after the case is sent, and lifted actions are not removed.

**Why do the two action fields differ?** The deprecated `enforcement_action` shows only a refusal or null, so it misses the warning. `enforcement_actions` replaces it and includes warnings and bans.

**Which messages were flagged?** `transcripts` has at least one entry and is not paginated, so the list shown is complete. The null `user_profile_id` means that the message has no profile or that its profile can no longer be looked up.